An engineer at a yoga studio is adding live classes to the booking app and wonders what information a call needs before anyone can join with camera and microphone. The ui-toolkit/web skill in the Zoom plugin for Claude shows the answer in its minimal example for the Zoom Video SDK UI Toolkit, a pre-built video interface library. One config object holds the token, the session's name, the participant's name and the feature switches:

```javascript
const config = {
  videoSDKJWT: "YOUR_JWT",
  sessionName: "test-session",
  userName: "User",
  featuresOptions: {
    video: { enable: true },
    audio: { enable: true }
  }
};
```

The skill lists `videoSDKJWT`, `sessionName` and `userName` as the required session settings. Inside `featuresOptions`, `video: { enable: true }` and `audio: { enable: true }` turn on those two features. The strings "YOUR_JWT", "test-session" and "User" are placeholders, so the engineer replaces them with real values.